Amara builds monitoring dashboards from the telemetry that her team's Claude Code installations export. One chart groups activity by MCP server name. After the team updates, she finds that the set of names in the chart differs from last month's, and she checks her queries for a mistake.

A change in Claude Code 2.1.323 bears on this. The release changed which MCP servers are reported by name in OpenTelemetry exports, so that the list follows the current connector directory. Whether a server appears under its name in the export is now tied to that directory as it currently stands.

For Amara, the practical step is to compare the names her dashboard filters rely on with what exports from 2.1.323 contain, and to adjust any filter built on the earlier set of names.